A warehouse inventory app lets staff ask how many units of an item are left, and Claude answers by calling a stock-lookup function on the company's server. The developer delays adding more functions because he suspects that each call carries an extra Anthropic fee.

On the Claude API, his function is a client-side tool: Claude returns a `tool_use` block, his code runs the lookup, and he sends back a `tool_result`. Requests with client-side tools are priced the same as any other Claude API request, by input and output tokens. New functions raise the cost through the tokens that their definitions, calls and results add.

Server-side tools, which run on Anthropic's infrastructure, are the different case: they can incur additional charges based on their specific usage. He should check for such charges if he later adds one, such as web search.